# Forum thread: "I edited the workspace ID and nothing moved"

**Question**

I use the `ant` CLI against the Claude API. I ran `ant profile set workspace_id wrkspc_01... --profile other-ws`, but commands under that profile keep showing resources from the previous workspace. Did I edit the wrong thing?

**Accepted answer**

You edited the right key, but that is half of the procedure. Changing the workspace or organization of a profile (a named sign-in with its settings) means writing `workspace_id` or `organization_id` with `ant profile set` and then signing in again. Your commands are still authenticating with the token from your earlier sign-in. That token is scoped to the old workspace, and the edit doesn't rebind credentials that were already issued.

To rule out a typo first, use the two commands that only read:

```bash
ant profile list
ant profile get --profile other-ws
```

The first takes no arguments and shows your profiles, so you can check the spelling of the name. The second inspects `other-ws` alone and leaves it as it is.

Then get a token for the new workspace and confirm the result:

```bash
ant auth login --profile other-ws
ant auth status
```

In the status output, the rows marked `(active)` show which credential source and workspace won.

**Follow-up from the asker**

That fixed it, but my plain `ant` commands now use `other-ws` too.

**Reply**

A sign-in that names a profile makes that profile active. Run `ant profile activate default` to return to `default`.